**Q: My understanding is that with the Metaview plugin, Claude works next to Metaview's own AI agents. Is that how it's pitched?**

Yes. Metaview, which calls itself "The AI platform for recruiting," has AI agents of its own, and its listing in the Claude marketplace presents Claude as something to use together with them. The wording on the listing is: "Use Claude alongside Metaview's AI agents to turn every conversation and signal into faster, better hiring decisions." The promise of faster and better hiring decisions is Metaview's claim about its plugin, made on its marketplace page.